**Q: Our Kubernetes manifest sets the organization ID and a token file path, and I expected Claude API federation to kick in with an empty SDK constructor. It doesn't. What's absent?**

The federation rule ID. Workload Identity Federation (WIF) swaps a JWT from your identity provider for an Anthropic token, and the Anthropic SDK's direct environment-variable path turns on only when three pieces are present together: the rule's `fdrl_...` ID, your organization's UUID, and the identity token. The token can come from `ANTHROPIC_IDENTITY_TOKEN_FILE` or from `ANTHROPIC_IDENTITY_TOKEN`, and either one is enough.

```bash
export ANTHROPIC_FEDERATION_RULE_ID="fdrl_..."
export ANTHROPIC_ORGANIZATION_ID="<organization UUID>"
export ANTHROPIC_IDENTITY_TOKEN_FILE="/var/run/secrets/anthropic.com/token"
```

With all three set, no constructor arguments are needed. Drop any one of them and this path stays inactive. The organization UUID appears on the Organization page in the Claude Console.